Picture a writing assistant built on Claude, where subscribers from other businesses type their own prompts and read whatever open-ended reply the model gives. The company behind it can get Enterprise Frontier Safeguards (EFS), a beta program, approved for internal use, but that application stops short of the assistant. Every customer has to request EFS or Legacy zero data retention (Legacy ZDR) on its own, unless Anthropic has allowed the company to check eligibility itself. Anthropic calls a product of this kind a promptable offering.